**Q: For my Zoom Meeting SDK app on Windows I was going to use /MD as the runtime library for both Debug and Release. Is that what the template does?**

It uses /MD only for Release. The Visual Studio template in the Meeting SDK Windows reference of the partner-built Zoom plugin for Claude (in Anthropic's knowledge-work-plugins repository) sets a different value for each configuration. Under the C/C++ settings, at Code Generation → Runtime Library, the Debug configuration uses Multi-threaded Debug DLL (/MDd), and the Release configuration uses Multi-threaded DLL (/MD). To match the template, change your Debug configuration to /MDd and leave Release on /MD. Both values are DLL variants of the runtime library setting.